**Q: Should my client treat a gap in events as a dead connection when streaming a Claude Messages API response that has web search enabled?**

Not automatically, because one gap is part of normal operation. With streaming enabled, the web search events arrive in the same stream as everything else, and the stream pauses while the search itself runs.

You can predict where the pause falls. First a `content_block_start` event opens a `server_tool_use` block named `web_search`, and the query streams in through an `input_json_delta`. The quiet period comes right after that. It ends when a `content_block_start` event delivers the `web_search_tool_result` block with the results. If the last thing your client saw was the search query, the silence is most likely the search in progress.